After 24 hours, the Linear bridge for Claude Managed Agents in anthropics/claude-quickstarts (`managed-agents/linear`) stops honoring a signed reply route. It can tell the age because an issued-at time is part of the signed text. The cutoff exists so that a route with repeatedly failing delivery cannot remain usable indefinitely, but it also means a run that takes more than a day never gets its answer posted to Linear. Deployments with runs that long should increase `MAX_AGE_SECONDS`, found in `src/route-signature.ts`.